**Diagnosing failed authentication in a Zoom Windows Meeting SDK app**

When a Windows app cannot authenticate with the Zoom Meeting SDK, there is a four-part sequence to follow. Inspection of the JWT, the JSON Web Token passed to the SDK, comes first. Second is a look at what the `SDKAuth` call returned. The third check establishes whether the result callback, `onAuthenticationReturn`, is ever invoked. A network test comes last. That ordering is the one given under "Troubleshooting Steps" in the Zoom plugin's authentication guide for the Windows Meeting SDK.